"New metric vs new behaviour", an item in the `incident-investigate` checklist of Anthropic's claude-tag-oncall plugin, describes a particular graph shape: a ratio that steps from nothing to the alert level exactly at a deploy and then holds flat. According to the checklist, this may be new instrumentation counting failures that the old build was already producing silently. Before calling it a regression, one should check whether the metric had any data before the rollout.